**Q: I load the Zoom Apps SDK from the CDN and get a redeclaration error on my `let zoomSdk = ...` line. My guess is that the CDN build already defines that name. Correct?**

Correct. When the Zoom Apps SDK is loaded from the CDN, it already defines `window.zoomSdk`, so writing `let zoomSdk = ...` redeclares it. The forum checklist in the partner-built Zoom plugin for Claude lists this as a common failure under the heading "zoomSdk redeclaration" (CDN).

The checklist gives two fixes. You can stay on the CDN and refer to the existing object under a different name:

```js
const sdk = window.zoomSdk
```

The other option is to load the SDK through an NPM import instead of the CDN.